The sample results bullet on page 1 of the earnings-analysis skill's report template (Anthropic's anthropics/financial-services repository) models how to write up a beat. It compares quarterly revenue with two benchmarks, the firm's own estimate and consensus. It names the specific driver, gives segment growth year over year (YoY) against estimates, records which products or initiatives management highlighted as growth drivers, and links the beat to a thesis point.